**Stopping Bazel rebuilds when you and Claude alternate**

When Bazel 8 or earlier rebuilds as you and Claude take turns in a Claude Code project, the remedy is a pair of flags in Bazel's config that both carry your `PATH` value:

```
--action_env=PATH=<your PATH>
--host_action_env=PATH=<your PATH>
```

Anthropic gives this advice alongside a change in Claude Code 2.1.347, which altered the `PATH` that Claude uses. The alteration was made for that release's new `rm` check, the one that guards the home folder, the disk and top-level system folders.